**The `claude-code` value under `engines`**

In a Claude Code plugin manifest, `claude-code` under the `engines` field holds a semver range of Claude Code versions, for example `">=2.1.0"`. If Claude Code can't read the value as such a range, it ignores the value at load time, and `claude plugin validate` prints:

```text
Must be a version range such as ">=2.1.0"; got "<value>". It will be ignored at load time.
```

Setting the value to a valid range clears the message.